Because a user profile webhook event holds only IDs, finding out what happened takes a follow-up lookup with `data.id`, the profile's ID. Handle a `404` there as a deleted profile. From the command line the lookup is `ant user-profiles retrieve`; in Go it's `client.UserProfiles.Get()`, in TypeScript `client.userProfiles.retrieve()`, and in Python `client.user_profiles.retrieve()`. All correspond to the Claude API's `GET /v1/user_profiles/{id}`. These events are part of the organization webhooks beta, and Anthropic doesn't send them, as delivery isn't live.